/actvox-inbox is a slash command in the ActVox plugin for Claude, which connects Claude to a shared ActVox workspace. The command lists the ActVox tasks and @mentions that are waiting for the agent. Listing is all it does to them: every task and every mention is left as it is after the command has run.